# Local exception or API rejection? Sorting JSON output failures in Python

JSON outputs make Claude's response follow a schema sent to the Claude API in `output_config.format`. When such a call fails in the Anthropic Python SDK, the kind of error narrows down the cause.

**A `TypeError` comes from the SDK.** In v1.0 and later, passing a schema dictionary as `output_format={...}` raises it. The dictionary has to be supplied through `output_config` instead.

**A 400 error comes from the API.** Two causes are worth checking:

- The request body still carries the deprecated `output_format` field from the beta. Moving the schema to `output_config.format` resolves it with no beta header. Keeping the old field works only alongside the `structured-outputs-2025-11-13` beta header.
- Citations are enabled together with `output_config.format`. Citation blocks have to be interleaved with text, and strict JSON schema constraints conflict with that.

**One lookalike is harmless.** This call uses the name `output_format` and is correct as written:

```python
response = client.messages.parse(
    model="claude-opus-5-6",
    max_tokens=1024,
    messages=[{"role": "user", "content": "Extract the contact: John Smith (john@example.com)"}],
    output_format=ContactInfo,
)
```

Here `ContactInfo` is a Pydantic model. Given a Pydantic model, `parse()` and `stream()` both send it to the API as `output_config`, so the code needs neither an edit nor a beta header.

**Two further limits belong on the same checklist.** Prefilling, which means supplying the start of Claude's response, can't be used in a request that has JSON outputs. Web search is allowed and the request succeeds, but the JSON that comes back carries no citations.